**Tunnel certificates in anthropic-sdk-rust: which methods, which return types?**

Use `client.beta().tunnels().certificates()`, a beta group nested under tunnels in the Anthropic Rust SDK. Every endpoint includes the ID of the tunnel that the certificates belong to.

| Method | Endpoint |
| --- | --- |
| `create(CertificateCreateParams)` | `POST /v1/tunnels/{tunnel_id}/certificates` |
| `list(CertificateListParams)` | `GET /v1/tunnels/{tunnel_id}/certificates` |
| `retrieve(CertificateRetrieveParams)` | `GET /v1/tunnels/{tunnel_id}/certificates/{certificate_id}` |
| `archive(CertificateArchiveParams)` | `POST /v1/tunnels/{tunnel_id}/certificates/{certificate_id}/archive` |

Awaiting `list` returns `Page<BetaTunnelCertificate>`. The other three methods, `create`, `retrieve` and `archive`, each return one `BetaTunnelCertificate`. `create` and `list` work on the tunnel's collection of certificates, whereas `retrieve` and `archive` target a single certificate by its ID. The group has no delete method, so `archive` is the available call for a certificate you have finished with.